Substitute teachers request a day's lesson pack from a classroom tool, and its Claude agent prepares math, then reading, then science, then art. None of the four depends on another, yet each waits for the previous one to finish.

When independent subtasks run one after another, the Claude API latency lever is subagents side by side: the agent hands each subtask to its own subagent and they work in parallel. Every subagent can have its own model and effort setting, so the art activity doesn't have to use the same configuration as the math problems.

Cost can rise with this design. Each subagent reads its own context, and requests sent together don't share a cache. The developer reports cost per task next to the seconds saved, and confirms on the project's eval that lesson quality held before keeping the change.